**Briefing: how Anthropic's financial services guide to autonomous AI agents ends**

Anthropic's financial services guide to building autonomous AI agents finishes with Chapter 08, titled "Getting started." The chapter is short. It sums up the guide, makes one claim about the technology involved, and tells readers where to go next.

*The summary.* Looking back over the earlier chapters, the guide says it has shown how teams like the reader's own are putting AI agents to work on real problems. It names three kinds of work: "automating painful workflows, delighting customers, and staying ahead of compliance requirements." These cover internal operations, the customer experience and regulatory obligations.

*The claim.* The guide then argues that a financial services team can do the same with two ingredients. Claude, Anthropic's AI model, provides the intelligence, and AWS (Amazon Web Services) provides the infrastructure. According to the guide, the two together give a team "everything needed to join them," where "them" refers to the teams already using agents. This is the guide's own assertion, and the chapter does not tie it to a particular Claude model version.

*The call to action.* Anthropic urges readers to begin building now and asks whether they are ready to move "from endless planning to agents that ship." It offers two contacts, Anthropic at sales@anthropic.com and AWS Financial Services, and it directs readers to https://claude.com/solutions/financial-services to learn more.